**Q: Which skills come with Review Replies for Etsy?**

The Review Replies for Etsy plugin in the Claude marketplace includes five skills, each aimed at one seller task:

- `buyer-follow-ups` shows which buyers are due a message.
- `handle-bad-review` answers a negative or unfair review.
- `reply-to-reviews` drafts public replies to reviews.
- `review-patterns` summarizes what buyers praise and complain about.
- `use-reviews-in-listing` improves a listing with what buyers say.

Two of the five, `reply-to-reviews` and `handle-bad-review`, deal with answering reviews. Another two, `review-patterns` and `use-reviews-in-listing`, draw lessons from reviews. The remaining skill, `buyer-follow-ups`, concerns messages to buyers, such as a thank-you or a shipping note.